**`PERMISSION_REPLY_RE` in a Claude Code channel's inbound handler**

`PERMISSION_REPLY_RE` is the regex that `webhook.ts`, a TypeScript sample Claude Code channel (MCP event server), applies to an inbound body after the sender check passes. A match emits `notifications/claude/channel/permission` with the lowercased `request_id` and a `behavior` of `'allow'` or `'deny'`. Other text goes to Claude as `notifications/claude/channel` with `content` and `meta`. Channels are in research preview; Team and Enterprise organizations must enable them.

```ts
const PERMISSION_REPLY_RE = /^\s*(y|yes|n|no)\s+([a-km-z]{5})\s*$/i

const m = PERMISSION_REPLY_RE.exec(body)
if (m) {
  await mcp.notification({
    method: 'notifications/claude/channel/permission',
    params: {
      request_id: m[2].toLowerCase(),
      behavior: m[1].toLowerCase().startsWith('y') ? 'allow' : 'deny',
    },
  })
  return new Response('verdict recorded')
}
```